**Q: I swapped "sonnet" for "opus" in the Claude Sonnet 5.5 system card link. Is that the right address for Claude Opus 5.5?**

Not quite, because the paths differ. Claude Haiku 5.5, Claude Sonnet 5.5 and Claude Opus 5.5 are each described in a system card of their own (the detailed documentation for a model), and the listed addresses are:

- Claude Haiku 5.5: https://www.anthropic.com/document/claude-haiku-5-5-system-card
- Claude Sonnet 5.5: https://www.anthropic.com/document/claude-sonnet-5-5-system-card
- Claude Opus 5.5: https://www.anthropic.com/claude-opus-5-5-system-card

The Haiku and Sonnet links have `/document/` in them, while the Opus link does not. Copy the Claude Opus 5.5 address as written above instead of deriving it from the Sonnet one.